**Why does our admin runbook start with `ant profile list`?**

*Seems like a throwaway step before `ant auth login --profile admin --admin`. Can I delete it?*

Leave it in, because it records what you need to restore. The output marks the active profile with an asterisk, and the login that follows replaces it.

That login does two things. The `--admin` flag adds `org:admin` to the scopes a sign-in already requests, so you can change things across your Claude organization, whereas a usual sign-in works in one workspace. The command also sets `admin` as the `ant` CLI's active profile, and your other shells share that setting. Any client there that relies on the active profile, including `ant` itself, can run as an admin until you switch back. Write down the asterisked name and reactivate it during cleanup.